**Can an admin disable live sharing as its own setting, apart from the one for Claude Data?**

Yes. Admins can turn Claude Data on or off at any time in Organization settings > Artifacts, and they can turn live sharing on or off separately in that same place. Live sharing is the Claude Data feature that lets people in an organization who open a shared dashboard see results from the sharer's connections, even if they don't have access to the data source behind it. It starts on by default on Team plans and off by default on Enterprise plans.